**`overloaded_error` in a Claude API stream**

`overloaded_error` is an error event that can appear in a streaming response from the Claude API. Its counterpart outside streaming is an HTTP status: in a non-streaming context, the same condition would normally correspond to status code 529. This mapping is given in a reference answer from the evaluation set of the Claude Cookbook retrieval augmented generation guide, published July 2, 2024. The wording is "normally", so 529 is the usual equivalent.